**Back when we enabled export, it only covered chats and project names. Is that still all it does after an update?**

Only on old versions. Claude Desktop on third-party (3P) before 4.23118.0 exports just sessions, their output files, and project names. If `enabled` (import) or `exportEnabled` (export) under `claudeAiImport` is already on, the setting extends to the other kinds of data, such as memory, scheduled tasks, saved skills, and uploaded plugins, as soon as a user's app updates to 4.23118.0 or later. It extends to designs and slide decks at 18.19841.0 or later.

With `enabled`, users can import that data, and with `exportEnabled` on as well, they can export it. To stop import or export, turn off the matching setting.